A consent draft, a signatory checklist and review prompts are the end products of one workflow in Anthropic's anthropics/claude-for-legal repository. The draft is written in house format from the closest precedent, found by searching the consents repository or, where none exists, taken from seed consents in the plugin's CLAUDE.md. Before that search, the action is identified and labelled routine or review-flag (a major one-off action), and a review-flag label brings an outside counsel warning plus a confirmation step. This sequence belongs to the written-consent skill of the corporate-legal plugin.